Students on a coding-bootcamp platform wait too long for hints, and the monthly Claude API bill is climbing. The hints are good, the prompts were tuned for Claude Opus 5.5, and the developer does not want to switch models.

Effort fits: it is a setting, chosen per request, that trades intelligence for latency and cost within a single model. When costs are too high and quality is fine, the move is to try lower effort on the current model, here `low` instead of `medium`, the default for Claude Opus 5.5.

The intelligence given up is real. On Anthropic's internal coding benchmark of 134 repository tasks, run October 21 to 23, 2026, on Claude Managed Agents, Claude Opus 5.5 passed 72.1% of attempts at $4.78 each at `medium` and 63.0% at $1.84 at `low`. The developer compares hints at both levels before switching.